Claude for Microsoft 365 connects Claude to the Microsoft suite in two ways. Add-ins put Claude inside four applications: Word, Outlook, Excel and PowerPoint. The M365 connector (M365 is short for Microsoft 365) lets Claude search Outlook, Teams, SharePoint and OneDrive. Anthropic's Claude Science product guide describes both mechanisms, and Outlook is the one application that it names for both the add-ins and the connector.